**`input_transformations` and the `thinking_dropped` entry (Claude API)**

`input_transformations` is the response field in which the Claude API reports that it dropped a thinking block. On Claude Sonnet 5.5 this happens when `thinking.block_binding.prefix_mismatch_behavior` is `"drop_block"` (beta header `thinking-binding-controls-2026-08-01`) and content before the block has changed. The entry gives a type, the path of the dropped block and a reason. The Python SDK exposes it through `to_dict()`:

```python
print(response.to_dict().get("input_transformations"))
# [{'type': 'thinking_dropped', 'path': 'messages.1.content.0', 'reason': 'prefix_binding_mismatch'}]
```